Calls, text messages, and contacts make up the customer conversations that Claude can reach once a team connects a particular business phone system from the Claude marketplace. That plugin is Quo, and the short line that introduces it in the marketplace reads "Surface call insights and missed opportunities."